An indie developer gave her game-writing assistant a way to keep notes about characters between sessions. Claude now asks to use it, but her dispatcher only knows her own tools and answers with an unknown-tool error.

She has declared the Claude API memory tool (`{"type": "memory_20250818", "name": "memory"}`) without routing its calls. In the Python agent loop of the Claude Cookbook context engineering notebook, the application executes memory calls itself. A `tool_use` block named `memory` goes to a memory handler object, and every other call goes to the regular tool function:

```python
if call["name"] == "memory" and memory_handler is not None:
    result = memory_handler.handle(call["input"])
else:
    result = execute_research_tool(call["name"], call["input"], notes)
tool_results.append(
    {"type": "tool_result", "tool_use_id": call["id"], "content": result}
)
```

Whatever `handle` returns is sent back to Claude as a `tool_result`, exactly like the output of any other tool.